# How files reach an agent in Claude Managed Agents

An agent in Claude Managed Agents works inside a sandbox that belongs to its session. Giving it a file takes two steps. You first upload the file through the Files API, which returns a file ID. You then mount that file in the session's sandbox, where the agent can read and process it.

In the Python SDK, the upload is one call:

```python
file = client.files.upload(file=Path("data.csv"))
print(f"File ID: {file.id}")
```

Mounting happens through the `resources` array, which C# and Go spell `Resources`. Each file entry has the type `"file"` and carries the uploaded file's ID as `file_id`. In the following Python code, `agent` and `environment` are objects that already exist:

```python
session = client.beta.sessions.create(
    agent=agent.id,
    environment_id=environment.id,
    resources=[
        {
            "type": "file",
            "file_id": file.id,
            "mount_path": "/data.csv",
        },
    ],
)
```

The `mount_path` is interpreted under the session's uploads directory. A value of `/data.csv` therefore places the file at `/mnt/session/uploads/data.csv`, and that longer path is where the agent reads it.

Claude Managed Agents is a beta feature, identified by the beta header `managed-agents-2026-04-01`. File support has beta status on four platforms: the Claude API, Amazon Bedrock, Claude Platform on AWS and Claude Models on Google Cloud (Anthropic managed). The upload-and-mount flow has one platform exception, because sessions on Amazon Bedrock get their files without the Files API.